**Q: Office finally started passing my Entra ID sign-in to the Claude for M365 add-in, and my old chats vanished. They'll merge over eventually, right?**

No, they won't be merged. In a third-party platform deployment without a Claude account, if Office has not supplied the Microsoft Entra ID sign-in since the add-in's local storage was created, Claude for M365 saves conversations under a per-installation identifier, a random device identifier. Those conversations belong to the installation and not to your directory account.

Once Office supplies the sign-in, the add-in stops listing them, and it does not move them to the Entra ID identity. The switch itself doesn't erase them: they remain on disk on that device.